**My test call to Claude on Amazon Bedrock succeeded with a user profile ID attached. So the ID is verified as one of ours, correct?**

No, success doesn't establish that. On Amazon Bedrock, a successful response is not confirmation that the user profile ID you sent matches any of your user profiles, and Claude Models on Google Cloud (Google managed) behaves the same way. Malformed IDs do get a `400`, on Bedrock for the requests that can carry an ID, but avoiding that error is different from matching a profile you own. A passing test call therefore can't serve as your check that the right end customer's ID was sent. Use only IDs from user profiles you created, and send them only from linked accounts or projects.